Sending Claude only the path of an `@`-mentioned file, rather than what the file contains, became possible in version 2.1.299 of Claude Code, Anthropic's agentic coding tool. In this mode the paths are handed over for Claude to open with its own file tools. The option is controlled by an environment variable named `CLAUDE_CODE_DISABLE_FILE_MENTIONS`.